Austin Lau, a growth marketer at Anthropic, sees his role evolving rapidly. In Anthropic's January 26, 2026 article about the ad workflows he built with Claude Code, he said, "I think growth marketing is going the way of almost like a product manager." He explained the comparison this way: "We're not only able to execute on campaigns, we're able to actually build products in order to help us achieve our targets."